# How the sandbox changes a website embedded in an MCP App

An MCP App in Claude renders its UI in a view, and the view can load a developer's own website in an `<iframe>`. That embedded site inherits the sandbox of the surrounding view, and the browser handles it as a third-party frame. Several familiar browser features behave differently as a result.

**New windows.** Neither `window.open()` nor a link with `target="_blank"` opens anything. Opening a link takes two steps: the site posts a message to the view, and the view's script verifies `event.origin` and then sends `ui/open-link`.

**Browser dialogs.** Calls to `alert()`, `prompt()` and `print()` do nothing. A call to `confirm()` returns `false`, so code that waits for a confirmation never takes the "yes" branch. Dialogs have to be part of the page itself.

**Files.** Following a link to a file doesn't download it.

**Navigation.** The site is free to move its own frame to another page and to submit forms to its own origin. The Claude page around it is out of reach, and the site can't navigate it.

**Redirects.** When the frame is redirected, Claude must allow the destination origin and each origin along the way. A chain that runs from `https://editor.example.com` through `https://auth.example.com` and back needs both origins allowed.

**Full screen.** Plan for `Element.requestFullscreen()` to fail, both in embedded sites and in the views themselves. A video player's full-screen button is the common case, and a design shouldn't depend on it.